**A conversation about a writer-verifier pipeline on Claude Opus 5**

Two engineers were planning a coding harness in which Claude Opus 5 directs subagents, which are additional agents that it delegates work to.

**Mara:** I want one subagent to write code and another to check it. Will they clobber each other's files?

**Tomas:** That arrangement is a writer-verifier pattern, and Claude Opus 5 runs it effectively. It coordinates teams of subagents well, and cases of agents overwriting one another's work are few. The thing to watch is spending. For a cost-sensitive workload, cap the delegation.

**Mara:** For the checking agent, I drafted "be conservative" so that it won't flood us.

**Tomas:** I would take that out. Claude Opus 5 might follow it literally and report less, and "only report high-severity issues" carries the same risk. Have it report everything, then filter in a separate pass.

**Mara:** Won't a full report be mostly noise?

**Tomas:** As a reviewer, Claude Opus 5 has high precision and recall. It finds real bugs at a high rate on each pass, and the extra findings are mostly real issues, not false positives.

**Mara:** What about effort, the parameter for how much the model thinks? Our config still has values from the previous model.

**Tomas:** Then re-run an effort sweep, testing the levels against our own evals. The Claude Opus 5 default is `high`, so start there. Demanding coding and agentic work justifies stepping up to `xhigh`.

**Mara:** Does the review need that much?

**Tomas:** Review accuracy on Claude Opus 5 holds at lower effort settings. We can run a fast pass at review time and a more thorough one later.